**Can I see who created an agent from what the Bedrock archive call returns?**

Look at the `created_by` field. In Anthropic's example response for the beta Archive Agent endpoint for Claude Managed Agents on Amazon Bedrock (`POST /anthropic/v1/agents/{agent_id}/archive`), it identifies an AWS IAM role:

```json
"created_by": {
  "arn": "arn:aws:iam::111122223333:role/ExampleRole",
  "role_id": "AROAEXAMPLEID",
  "type": "role_actor"
}
```

The object has three keys. Its `type` is `role_actor`, its `arn` holds the role's Amazon Resource Name (ARN), and its `role_id` holds the role's ID. Don't confuse it with `execution_identity`, a different field on the same agent object, which in the example points to another role, `ExampleAgentRole`.